**An empty result after retrying a disconnect**

The offboarding job at a freight quoting service timed out while disconnecting a shipper. Its retry came back with an empty list, and the on-call developer wonders whether retrying did any harm.

The job calls `https://auth.claude.com/v1/oauth/revoke`, which unlinks customers in Claude Platform OAuth Linked billing (beta). Its response field `revoked_connection_ids` names each connection that this request ended. When the list is empty, there was nothing to end, usually because the connection was already over or the ID wasn't recognized. Repeating a request that sends `connection_id` is therefore safe.

An empty list doesn't tell those causes apart, so confirm the customer's status, authenticating as the app's operator service account:

```bash
curl "https://api.anthropic.com/v1/user_profiles/uprof_01HV9Z?oauth_app_id=clid_01ABcDeFgHiJkLmNoPqRsTuV" \
  -H "authorization: Bearer $ANTHROPIC_AUTH_TOKEN" \
  -H "anthropic-version: 2026-10-21" \
  -H "anthropic-beta: user-profiles-search-2026-08-30"
```

A `connection_status.type` of `disconnected` means that the profile's connections have ended.